Listing sessions from a Claude Agent SDK `SessionStore` can work in two ways. The fallback path calls the store's `listSessions` and follows it with one `load` per session. The other path lets `listSessions({ sessionStore })` obtain the metadata of every session in one call, using summaries that the adapter keeps up to date within its `append` method. To get the single-call path, implement the optional `listSessionSummaries` method, which the Python SDK names `list_session_summaries`:

```python
async def list_session_summaries(
    self, project_key: str
) -> list[SessionSummaryEntry]: ...
```